A shortlist for reducing Claude API spend might put an effort reduction first and prompt caching third by expected savings. Caching is still applied ahead of the effort change, because caching is a free win (it costs no output quality) and effort is a tradeoff (it exchanges cost for intelligence). The list position only earns each item its inclusion and its share of the eval budget. What sets the sequence is the application order: free wins, then effort and budgets, with model choice at the end.